**I use Claude Code daily and just logged in to our self-hosted Claude Managed Agents server. Is it fine to make `cma-server` my default profile?**

No, choose a different profile as the default. Running `cma-server-admin login` signs you in through your identity provider and writes an `ant` CLI profile called `cma-server`. If that profile is the default while you also use Claude Code, Claude Code can send your token to the Claude API.

You can still use the profile without making it the default: pass `--profile cma-server` on `ant` commands, in a terminal where `ANTHROPIC_BASE_URL` is set to your server's URL. The `ant beta:worker` commands ignore that flag and depend on the variable.